**Inference requests and the proxy in Claude Desktop on 3P**

Inference requests from sessions in the Claude tab and the Code tab of Claude Desktop on 3P travel through a single proxy, the one resolved for your inference endpoint (your gateway URL or provider endpoint). That proxy comes from the managed key `egressProxyUrl` or `egressProxyPacUrl`, or from the operating system. If your organization has deployed Claude Code managed settings, inference requests follow those instead.